**Full scope allowed** must be off in the dedicated scope of the Keycloak client that represents a self-hosted Claude Managed Agents deployment. The change is made from the client's **Client scopes** tab, where the administrator also removes every initial scope except `basic`. The list is paginated, and its second page contains two more entries to remove: `roles` and `web-origins`. Both changes belong to the realm setup for accepting the deployment's workload authorization grants.